A small nonprofit began accepting cryptocurrency donations, and its treasurer, Marisol, wanted to ask Claude about the public records behind those gifts instead of clicking through web pages herself. She wondered whether Claude could be linked to a service that reads blockchain records.

The Claude marketplace lists Etherscan as a connector for this purpose. The listing presents it as a way to "Explore wallets, tokens, transactions, contracts, logs, blocks, and gas across 60+ EVM chains with Etherscan." EVM chains are blockchains compatible with the Ethereum Virtual Machine. The listing calls Etherscan the most-used block explorer in crypto, a block explorer being a tool for browsing what a blockchain has recorded. Marisol can open the Etherscan page in the Claude marketplace and select "Add to Claude" to connect it.